Creating a Zoom meeting server-to-server (S2S) calls for an explicit host user ID, and the code should not depend on `me` to stand for that host. The Zoom plugin for Claude states this in its guide "Automatic Skill Chaining: REST API + Webhooks", whose Node.js example inserts the ID into the request URL:

```js
`https://api.zoom.us/v2/users/${encodeURIComponent(hostUserId)}/meetings`
```

The value of `hostUserId` is read from the environment variable `ZOOM_HOST_USER_ID`, which the guide lists as required for S2S meeting creation.